`environment: agents-prod` places the example `ant apply` job, which syncs Claude API resources through the `ant` CLI, in a GitHub environment that you should protect with required reviewers and restrict to main. It also sets the identity token's `sub` claim to `repo:<owner>/<repo>:environment:agents-prod`, the value that the Workload Identity Federation rule's `subject_prefix` must match. Pushing the `claude-lock.json` commit additionally requires `contents: write`.

```yaml
environment: agents-prod
permissions:
  id-token: write
  contents: write
```